**Finishing DeepSearchQA-900 in about two hours**

Roughly 2 hours is the time DeepSearchQA-900 takes in the Claude Cookbook agentic search harness when questions run at concurrency 50. Threads can share the Anthropic Python client because it is thread-safe, and 429 and 529 errors are retried by the SDK itself. Rate limits on server tools are separate: they appear as `too_many_requests` tool-result errors with no API exception, and the client-side fix is lower concurrency. The parallelism comes from running the harness's `sample()` function, called as below, inside a `concurrent.futures.ThreadPoolExecutor`.

```python
r = sample(q["problem"])
```